`BetaBrowserLeftClickDragConfig` holds the config overrides for the `left_click_drag` action in the browser toolset of the Claude beta Messages API. It is one of a family of per-action override objects. `BetaBrowserLeftMouseDownConfig` does the same job for `left_mouse_down`, `BetaBrowserLeftMouseUpConfig` serves `left_mouse_up`, and `BetaBrowserListTabsConfig` serves `list_tabs`. Each of these objects applies to the single action it is named after.